**Q: Signing key is downloaded and verified at `/etc/apt/keyrings/claude-code.asc`. What's the sources line for Claude Code, and do I just edit the URL if I want the newest releases?**

For the `stable` channel on Debian or Ubuntu, register the repository and install:

```bash
echo "deb [signed-by=/etc/apt/keyrings/claude-code.asc] https://downloads.claude.ai/claude-code/apt/stable stable main" \
| sudo tee /etc/apt/sources.list.d/claude-code.list
sudo apt update
sudo apt install claude-code
```

Editing the URL alone isn't enough. The `latest` channel, which serves every release as soon as it ships, changes both the URL path and the suite name that follows it:

```bash
echo "deb [signed-by=/etc/apt/keyrings/claude-code.asc] https://downloads.claude.ai/claude-code/apt/latest latest main" \
| sudo tee /etc/apt/sources.list.d/claude-code.list
```

Claude Code doesn't auto-update apt installations; upgrade with `sudo apt update && sudo apt upgrade claude-code`.